**Prerequisites checklist for running Claude Tag through Terraform?**

You need three things:

1. A Claude Enterprise organization. The Claude Tag API is in beta, and no other kind of organization can use it.
2. That organization's ID, set as `organization_id` in the Anthropic provider block.
3. An Enterprise Admin API key for the same organization.

The key and the ID must match. If the key belongs to a different organization, a safeguard called the organization pin stops the provider. One item that you can leave off the list is the beta header: the API's header value is `experimental-claude-tag-2026-10-21`, and the provider sends it for you, so your configuration doesn't set it.